# Ask an engineer: "One session needs a different system prompt. Do I create another agent?"

**The question.** *My TypeScript app uses Claude Managed Agents with one stored agent. Occasionally a single session should run with a different system prompt. Should my handler call `agents.create` for those cases, or skip the agent and put `system` directly on the session?*

**The answer.** Neither. Take the two ideas in turn.

Skipping the agent does not work, because every session needs an agent that already exists. `client.beta.agents.create()` comes first, and `client.beta.sessions.create` points to the result, either briefly as `agent: agent.id` or in full:

```typescript
const session = await client.beta.sessions.create({
  agent: { type: "agent", id: agent.id, version: agent.version },
  environment_id: environment.id,
});
```

In both of these forms, `model`, `system` and `tools` come from the agent object.

Creating an agent inside the handler runs against how agents are meant to be used. They are persistent, reusable and versioned: you create one, keep its ID, and hand that ID to each subsequent `sessions.create`. The request path should contain no `agents.create` call.

What fits your case is a third form of the `agent` field, `agent_with_overrides`. It lets a session replace `model`, `system` or `tools`, and the replacement applies to that session alone. Your other sessions, which use the short or object form, keep taking their settings from the agent.

For the exact TypeScript fields of the override form, consult the TypeScript SDK repository or the docs page on overriding agent configuration for a session. Do not derive them from a cURL body or another language's SDK.